A civil rights clinic supervisor likes to read how each student thinks a case is going: its strengths, the concerns, the strategic questions. With students now generating memos from case notes, he fears that this part will arrive machine-written.

The `status` skill in the legal-clinic plugin of Anthropic's claude-for-legal repository addresses that fear directly. Its internal summary, produced by `/legal-clinic:status internal`, contains a section headed "Student's assessment". The skill states that it does not replace that section, because the assessment is the student's own thinking. The draft can scaffold it but cannot write it.

The internal template reinforces this with a closing label telling the student to "revise the assessment section especially; that's your thinking, not a summary of notes". Other parts of the memo, such as procedural posture and upcoming dates, are summarized from the case notes.